A task given to Claude in the Code tab of the Claude desktop app sometimes needs to outlast the time the app stays open. If you know in advance that the work is long, you can send it somewhere it keeps going after the app is closed. If the length surprises you midway, the session already in progress can be moved to that same place. In Claude Code Desktop, the destination in both cases is the cloud.